Consider an HTTP Model Context Protocol (MCP) server that stores a shopping cart per `Mcp-Session-Id`. After migration, its state map is keyed by a handle instead of the session, a new creation tool returns that handle, and every stateful tool accepts it as a parameter:

```
create_basket()           -> returns basket_id
add_item(basket_id, ...)
```

Those three edits (a handle-keyed map, a `create_*` tool and a handle parameter) form the mandatory migration that SEP-2567, created on 2026-03-11, sets for HTTP servers that use the session header.